**A finished tool call arrives, but the turn has only paused**

Say a paused response on the Claude API contains one whole call to your weather tool and was cut off partway through a second call. The cut-off call is incomplete, so it must be neither parsed nor run. The whole one goes back as a `tool_use` block, together with the turn's other complete blocks, and without a `tool_result` at this stage. That is the client tool rule for paused turns in Resumable Messages, a beta feature.